**Noise floor comparison**

The noise floor comparison places two quantities next to each other: the noise floor observed in an eval's pilot run, meaning the score variation that appears without any real change, and the improvement that the developer hopes to detect in the Claude app. The pilot is the small trial run made before the full set. The comparison is part of the minimum audit and comes before any spending on a full run.